**Is `expires_in` optional when answering a Claude Managed Agents workload grant?**

Always send it. Workload authorization grants, a beta feature of Claude Managed Agents that is available by request, are short-lived JWTs that Anthropic exchanges at your OAuth authorization server for an access token to your MCP server. Anthropic handles renewal, and `expires_in` is what lets it renew the access token before that token runs out. Put the field in every successful response, next to `access_token` and `token_type`, for example `"expires_in": 300`.